**Worked example: a home office for under $800**

Anthropic's Claude for commerce page includes a retail and marketplace demo titled "Budget to basket in one conversation." It features a consumer agent, which in the Claude commerce blueprint is a conversational layer embedded in a company's app to help customers move from intent to cart.

In the demo as Anthropic describes it, a shopper asks for a home office setup for under $800. The agent searches the catalog, weighs the trade-offs, and builds the cart. It also remembers details for next time, such as a small apartment with no storage.

These steps can be read against the consumer agent's five skills. The catalog search corresponds to catalog search and discovery, building the cart to cart actions and checkout, and remembering the apartment to personalization and memory. The remaining two skills are planning and shopping lists, and customer care.

Because an agent like this deals in prices and carts, the built-in safeguards are relevant. Anthropic says that the offering includes safety patterns running today's largest commerce agents: pricing and availability accuracy, limits on cart and refund authority, and escalation to a human.

Location matters to Anthropic's argument as well. Shoppers find, compare, and decide inside the company's app, it says, and check out without a marketplace or third-party assistant, which leaves the customer relationship with the company. For the internal counterpart, the merchant agent, Anthropic says that a single one handles work that once took a few operators, such as drafting promotions, catching price drift, or keeping the catalog current.